An auction house's weekly agent is halfway through describing 300 lots when the developer edits the recurring job's settings, raising the spending limit and switching a tool option. The work in progress carries on as if nothing had changed.

This is expected behavior for a scheduled deployment, the Claude Managed Agents feature (beta) that starts agent sessions on a cron schedule. Each session takes its values from the deployment when it starts. A changed `budget`, the per-run spending cap, applies to runs started afterward, and a session already running keeps the cap it started with. The `async_tools` setting, which runs the sessions with async tools, works the same way: a change applies from the next run.

To give today's cataloging session more room, the developer changes the cap through the session itself. The edit to the deployment will show up next week.